**Q: For really tiny things like tray icons, I suspect it's better to have Claude use the keyboard than to click. Is that sensible?**

It is. For very small elements such as system tray icons or tiny checkboxes, Anthropic says keyboard shortcuts or tab-based navigation can be more reliable than clicking. If your workflow allows it, prompting the model to use the keyboard for specific steps can improve success rates. The advice comes from "Best practices for computer and browser use with Claude" (May 13, 2026), which covers the Claude 4.6 family and Opus 4.7.

If you control the UI being automated, the guide also advises making the targets larger, through a lower system DPI, browser zoom or UI scaling settings. Anthropic says even a modest size increase has a disproportionate impact on reliability.